Onboarding a new hire at a furniture maker means creating accounts, calendar entries and equipment orders, and an agent on Claude Fable 5.2 does it all while the office manager waits with nothing to read. The developer's platform has no mid-conversation system messages, so the agent loop cannot inject a "tell the user what you're doing" reminder partway through a turn.

For that setup, or any harness that can't add the reminder, one system prompt sentence takes its place:

```text
Every few tool calls, give the user a one-line update on where things stand.
```

Anthropic tested the sentence on workflow automation tasks, where it cut most long silent stretches. It should go into new conversations only: resuming a stored conversation after changing `system` can fail Claude Fable 5.2's prefix check and return a 400 error.